**Q: Who fills in the close details on a claude-for-manufacturing quality register row, and do they have to be there on every row?**

The `ncr-writeup` skill writes them, and they are required only once a row's `status` is `closed`. In Anthropic's claude-for-manufacturing plugin (GitHub repository anthropics/claude-plugins-official), the quality register record is the row each nonconformance report (NCR) leaves in the register. Its contract defines two close fields. `closed_at` is a timestamp with zone, or null, recording when the user said to close the NCR. `closed_by` is a string, or null, recording who said so, written as they gave it. The contract's sample row, which is still open, carries both as null:

```yaml
status: open
closed_at: null
closed_by: null
```